**The sample Bedrock session list response for Managed Agents has nulls in it. I assumed every session always has an ARN, so is the sample broken?**

The sample is valid. In the reference example for List Sessions (Amazon Bedrock), a beta endpoint, the session includes these values:

```json
"archived_at": null,
"created_at": "2026-03-15T10:00:00Z",
"resource_arn": null,
"status": "idle",
"updated_at": "2026-03-15T10:00:00Z"
```

`resource_arn` is the ARN of the session itself, not of an IAM role, and it is null for a session that was created without one. `archived_at` is null because the session isn't archived. `status` is `"idle"`, one of four possible values along with `"rescheduling"`, `"running"` and `"terminated"`. `created_at` and `updated_at` are date-time strings, and both read `"2026-03-15T10:00:00Z"` in this example.